**Why `/notes` and `/notes/todo.md` collide in a memory store**

In a Claude Managed Agents memory store, `/notes` is an ancestor of `/notes/todo.md`, so the beta Memories API treats the two paths as overlapping. Creating a memory at, or renaming a memory to, a path that overlaps another memory's path gets HTTP status 409. So does choosing a path that another memory already uses. The error in both cases has the type `"memory_path_conflict_error"` and is defined as `BetaManagedAgentsMemoryPathConflictErrorObject`.